# Decision guide: retiring a parameter from an Anthropic Python SDK helper

The hand-written code of anthropic-sdk-python is in `src/anthropic/lib/`: the packages `streaming/`, `tools/`, `credentials/`, `environments/`, `middleware/`, `sessions/` and `_parse/`, and the shared modules `_files.py`, `_retry.py`, `_scoped_client.py` and `_stainless_helpers.py`. When a parameter there, or elsewhere in the public surface, has to go before a major version, the repository's `CLAUDE.md` turns the choice on one question.

**Can the old behaviour still be honoured?**

*If yes, warn.* Four steps apply:

1. Leave the parameter in the signature, and make sure it still works.
2. Emit a `DeprecationWarning` whenever it is passed, choosing a `stacklevel` that points at the caller's line.
3. Add a `@deprecated` overload so that type checkers flag the call as well.
4. Delete the parameter at the next major version, and write the removal into `MIGRATION.md`.

*If it cannot be honoured at all, raise.* This is the only case in which an error takes the place of a warning. The SDK's example lives in the `tools/` package: `reject_unrestricted_paths`, in `lib/tools/_deprecations.py`, raises `TypeError`. The flag used to choose between two behaviours, and neither exists any more, so there is nothing left for it to select. The error message tells the caller what to pass instead.